Eleven tools appear on the Claude marketplace listing for Snyk's plugin, and five of them stand apart from the scanning and bill-of-materials group. The list opens with four of those five: `snyk_version`, `snyk_auth`, `snyk_logout` and `snyk_trust`. It closes with the fifth, `snyk_send_feedback`, placed after the six scanning and bill-of-materials tools. The plugin that lists all eleven is Snyk Security.